**Q: Atlassian Forge Skills is just for generating new projects, right? Nothing for checking or fixing an app?**

That's mistaken. Scaffolding is part of the Atlassian Forge Skills plugin, but its Claude marketplace listing names two further areas that concern checking and fixing. The first is pre-deploy review, meaning a review of the Forge app before it is deployed. The second is systematic debugging. Both sit in the same bundle of Forge-focused skills and MCP configuration for Atlassian Forge, next to the scaffolding and deployment skills.